**Giving an agent access with workload authorization grants**

Workload authorization grants (WAG), a beta feature of self-hosted Claude Managed Agents, let your server obtain an OAuth access token for each agent. Granting one agent access is the job of that agent's developer, who repeats four steps for every agent that calls the MCP server. First, declare the MCP server on the agent. Second, have the authorization server allow the agent. Third, create a vault and add a `wag` credential to it. Fourth, check the response to the credential request.